**Q: I've used rule engines where you declare a sender or subject filter in the config. What's the filter key for listeners in the claude-agent-sdk-demos email-agent?**

There isn't one. In Anthropic's email-agent demo, the TypeScript type `ListenerConfig` has only `id`, `name`, `description`, `enabled` and `event`, with no filter fields. You filter inside the `handler` function instead: test the email, return early when it doesn't match, and only then call methods on `context` (the `ListenerContext` object that performs actions such as notifying you).

```typescript
export async function handler(email: Email, context: ListenerContext): Promise<void> {
  if (!email.from.includes("example@email.com")) return;

  await context.notify("Notification message", {
    priority: "high"
  });
}
```

Here any message from another sender exits on the first line, and no notification is shown.